Claude Models on Google Cloud (Anthropic managed) comes with a warning for customers who have an existing discount. Anthropic asks them to contact their Anthropic or Google Cloud account executive before getting started with the offering, to ensure that their discounts are applied correctly. The timing matters because discounts cannot be applied retroactively to usage.